SDK auth callback success is step 2 of the Zoom Meeting SDK lifecycle on macOS, as described by the Zoom plugin in Anthropic's `knowledge-work-plugins` repository. It follows step 1, app startup and SDK initialization, and it precedes step 3, in which the join or start flow is selected. Once that selection is made, step 4 covers meeting controller registration and in-meeting feature activation.